Where should the "are you sure?" prompt go when Claude asks to delete a record? It belongs inline, immediately before your code invokes the function, which points to a manual agentic loop over the Claude API: one where you send the requests and run the tools. If the project is committed to the beta SDK tool runner, the gate depends on the SDK. Go has no way to take over the loop, so the tool's handler must check. C# code checks in `Run` and answers with a "user declined" result.